# Briefing: what lead-triage recommends and what it leaves to the owner

**Subject.** This briefing covers the happy-path example for the lead-triage skill in Anthropic's Small Business plugin. All people and companies in the example are sample leads.

**Coverage of the list.** Under the skill's "≤10 rule," a list of 10 leads or fewer is shown in full. The example works with 7 leads, so none is left out of the ranking.

**Recommendations.** Advice differs by the signal that each sample lead has given:

| Signal from the lead | Recommended next step |
|---|---|
| Replied with a product question (API limits) | Open with that question and offer a 20-minute demo |
| Good fit, visited the pricing page, no reply to outreach | Try a softer touch, such as a case study, in place of another demo ask |
| Opened an email only and is nearing stale | Make one more value-add touch, such as an ROI one-pager, before deprioritizing |

**Email.** The example's follow-up to the top lead, Sarah Chen, is displayed as a draft and is not sent. It still holds the placeholder `[Owner name]` and the placeholder `[Owner adds availability after booking]`, both of which are for the owner to complete.

**Calendar.** The proposal for the same lead lists three open slots of 30 minutes each within the next 2 business days. It ends with the line "No events created — pick one and book it directly." The owner therefore chooses the time and makes the booking.

**Relation to the plugin.** The plugin's README states that every skill pauses before taking action: "nothing sends, posts, or gets paid without your say-so." The unsent draft and the unbooked slots in this example are consistent with that statement.